**The `/compact` command in the Claude Agent SDK**

`/compact` is a built-in command, run in a Claude Agent SDK session by sending `/compact` as the prompt. It makes the conversation history smaller: older messages are replaced by a summary, and the important context is preserved. The command depends on there being something to work on. The session must already hold a conversation with enough prior messages to summarize, so `/compact` belongs after some exchanges with Claude and not at the very start.